Metering model usage per agent or per person on a self-hosted Claude Managed Agents server relies on request headers that say where each call came from. A header can carry the ID of the model call (`request_id`), the session (`session_id`), the session's environment (`environment_id`), or the session's agent (`agent_id`, even when a subagent makes the call). The sources `creator_subject` and `creator_issuer` describe who created the session. Name one of these sources in an `inference.headers` value written as `{ from: <source> }`, as in these entries with sample header names:

```yaml
x-call: { from: request_id }
x-env: { from: environment_id }
```